Cache invalidation grows with interleaved thinking, the Claude Platform feature for reasoning between tool calls. Without the feature, Claude thinks once, as its turn begins. With it, a model such as Claude Opus 4.8 can think again after each result, which leaves more thinking blocks sitting between the tool results. Dropping or clearing one of those blocks therefore invalidates a larger portion of the cache, and edits to thinking blocks become more costly.